**The workflow approval prompt in the Claude Code CLI**

The approval prompt appears before Claude Code runs a dynamic workflow, a JavaScript script that orchestrates many subagents in the background. In the CLI it lists the planned phases and offers these choices: **Yes, run it** starts the run, **Yes, and don't ask again for `<name>` in `<path>`** starts it and skips future prompts for that workflow in that project (offered only for bundled, saved, or plugin workflows run by name), **View raw script** lets you read the code before deciding, and **No** cancels. `Ctrl+G` opens the script in your editor. Pressing `Tab` while **Yes, run it** or **No** is selected adds a comment to your answer.